The computer-use-best-practices quickstart in anthropics/claude-quickstarts requires Python 3.11 or later. The `python3` that ships with macOS is 3.9 and will not work. A newer interpreter has to be installed first, for example with `brew install python@3.13` or the installer from python.org, and then used to create the virtual environment:

```bash
# Replace `python3.13` with whatever 3.11+ interpreter you installed.
python3.13 -m venv .venv
source .venv/bin/activate
```